Between segments of a live podcast recorded on Zoom, producer Femi wants to take one guest off the stage, remove a sponsor banner and hide the interactive panel. The Zoom Apps SDK Layers API has a separate clear method for each kind of drawn element, listed in the Layers API reference of the partner-built Zoom plugin in Anthropic's knowledge-work-plugins repository:

```javascript
await zoomSdk.clearParticipant({ participantUUID: 'uuid' });

await zoomSdk.clearImage({ imageId: 'id-from-drawImage' });

await zoomSdk.clearWebView();
```

For the guest, `clearParticipant` takes `participantUUID`, the meeting-specific participant identifier, and not the deprecated `participantId`. For the banner, `clearImage` takes the `imageId` that came back in the `drawImage` response. For the panel, `clearWebView()` hides the webview, the off-screen rendering of the app, and the app continues running afterward.